# Design note: owning and maintaining Claude Code instructions in a large repository

**Context.** Claude Code reads project instructions from CLAUDE.md files. A team with many subsystems has to decide how to structure those instructions and how to stop them from going stale.

**Rejected option: one root file.** In a large codebase this arrangement tends to drift toward an extreme. Either it accumulates every subsystem's conventions, so that each task spends context on irrelevant rules, or it remains too generic to be useful.

**Chosen option: per-directory files.** With the instructions split up, Claude gets the repository-wide rules along with just the conventions for the code in hand.

**Alternative kept open: a plugin.** If the per-directory files become numerous, a plugin published in an internal marketplace can take their place, giving the team a single set of conventions that everyone installs.

**Maintenance practices.**

1. *Pull request review.* A change to a CLAUDE.md file gets reviewed like any other documentation change, so the conventions keep tracking the code.
2. *A pass after each major model release.* An instruction written to work around an older model's limitation may be overhead once a newer model handles the case without help. A rule that forces refactors to proceed one file at a time, for example, can be deleted when the limitation behind it is gone.
3. *A `Stop` hook that suggests edits.* When Claude finishes responding, Claude Code passes a `Stop` hook the path to the session transcript. A script attached to that hook can go through the session and propose CLAUDE.md updates while the gap that the session revealed is still fresh.